**How Claude for Excel handles a linked workbook**

In a workbook where formulas link one sheet to another, a value is seldom isolated: a cell on one tab feeds cells on others. Claude for Excel, the sidebar that brings Claude into Excel on all paid plans, has four habits suited to that kind of model.

The first concerns context. Asked about a workbook, Claude reads every sheet before answering and then explains how the sheets connect. It does not guess from a partial view, and this prevents errors that incomplete context would cause.

The second concerns scope. A single broken reference can cascade, which means that its error passes to the cells that depend on it, sometimes across several sheets. Claude finds broken references and shows every affected cell, so the user grasps the full impact ahead of any repair. The Claude Academy HR headcount planning tutorial illustrates this: although the user had not asked about errors, Claude caught #REF! errors and mapped their effects across three sheets.

The third concerns control. Claude doesn't just fix a formula error. It explains the root cause, presents options and lets the user choose. In that tutorial, the user could resolve the #REF! error with 0, 1 or a custom value.

The fourth concerns durability. New calculated columns consist of real Excel formulas, not static values. They point to the relevant cells and apply conditional logic, such as rules by department or job level, so a later change in assumptions carries through automatically.